**Where `cache_control` goes on a citable search result**

`cache_control` marks a `search_result` block for prompt caching in the Claude API. It is set on the search result block itself, at the same level as `citations`, so one block can be cached and citable together. Prompt caching's minimum cacheable lengths and other requirements apply here as well.

```json
{
  "type": "search_result",
  "source": "https://docs.company.com/guide",
  "title": "User Guide",
  "content": [{ "type": "text", "text": "..." }],
  "citations": { "enabled": true },
  "cache_control": { "type": "ephemeral" }
}
```